**Q: I installed the math-olympiad plugin and noticed a file called verifier_patterns.md. What is it for?**

It is a reference file titled "Verifier Patterns — Olympiad Subset", part of the math-olympiad plugin in Anthropic's claude-plugins-official GitHub repository. It lives at `plugins/math-olympiad/skills/math-olympiad/references/verifier_patterns.md`. The file is written for a verifier with "no tools, only reasoning", so every pattern in it is a mental check to run on a candidate proof. According to the file, the patterns describe the specific ways proofs go wrong that self-verification misses. One example asks whether the claimed theorem, specialized to a famous object, would settle a known open problem.